**Q: Which Claude models can I run on Bedrock's global endpoint?**

Ten models are available on the global endpoint of Claude in Amazon Bedrock (`bedrock-mantle`), the endpoint type that routes dynamically across all available regions with no pricing premium:

- Claude Fable 5.1 and Claude Fable 5
- Claude Opus 5.5, Claude Opus 5, Claude Opus 4.8 and Claude Opus 4.7
- Claude Sonnet 5.5 and Claude Sonnet 5
- Claude Haiku 5.5 and Claude Haiku 4.5

Global availability is separate from model access, since Amazon Bedrock sets access criteria for each Claude model individually. Claude Mythos 5.1 and Claude Mythos 5 are not on the global endpoint list.